A tech lead at a scientific software lab notices that her AI coding tool follows project conventions on her laptop but not on her colleagues' machines, because only she has the file of project instructions. She wants everyone who downloads the code to get the same setup.

Anthropic's guide "Scaling agentic coding across your organization" recommends a project-level file for Claude Code, handled this way: name it `CLAUDE.md`, place it in the repository root, check it into git and commit it to the main branch. Claude automatically pulls such a file into context when starting a new conversation.

Once it is in git, the file is shared across sessions and with the team. The guide says committing it to the main branch ensures that every developer who clones the repository automatically inherits the project's Claude Code configuration and context.